**`warn` and the other baseline review flags**

`warn` is a `content_scan.assessment` value in the Claude Enterprise Plugins API with two possible meanings: a real warning, or a failed scan that was allowed in claude.ai. A security inventory should drop it from its tests only if every failed scan allowed there is acceptable. The baseline flags a plugin when any one of these holds:

- `content_scan.assessment` is `warn`, `fail` or `unknown`.
- `content_scan.status` is `errored`.
- `reach` is `remote`, as with a plugin that declares an MCP server or a CLI.